Someone who needs to produce a gateway configuration for RelayOrb, compare request reservations with an app's budget, or get local MCP recording running can find those three jobs covered by one entry in the Claude marketplace. That entry is the RelayOrb plugin, whose listing describes it in one line: "Generate RelayOrb gateway configurations, check request reservations against app budgets, and set up local MCP recording."